**One object per requested directory connector**

When current members of a Claude Enterprise organization ask for a connector from the connector directory, the beta Connectors API of the Claude API gathers their requests for that connector into a single object. There is no separate request ID to look it up by, because the object has none. The value of `directory_connector.id` serves as its address instead. This gathered object is the Connector Request, returned as `BetaConnectorRequest` with `type` set to `"connector_request"`.